The Create Service Account Workspace Member endpoint of the Claude API (`POST /v1/organizations/workspaces/{workspace_id}/service_accounts`) adds a service account to a workspace, but it refuses archived resources on either side. If the workspace named by `workspace_id` is archived, the response is HTTP 400. If the account named by `service_account_id` is archived, it cannot be added and the request is rejected.